**Q: For a public target, my understanding is that the S&P Global Corp Dev tear sheet drops ownership info before it touches the peer comps. Correct?**

Correct. The formatting notes of the Corporate Development (Corp Dev) template, in the S&P Global plugin's tear-sheet skill, say Valuation Context with peer comps (comparisons against peer companies) is required for public companies and must not be cut before the Ownership Snapshot. The same notes give an instruction for the Financial Summary: it should include R&D and free cash flow (FCF) conversion prominently. The template defines FCF conversion as FCF/EBITDA. It is kept in the anthropics/financial-services repository.